# One afternoon's failures, sorted

A document service uses Resumable Messages (beta) on the Claude API. A turn's first request carries no resumption token. A resuming request carries the token that arrived at the end of an earlier response. Here are seven failures and the action that each needs.

| Request | What happened | Action |
| --- | --- | --- |
| Resuming | 429 error | Resend, same token |
| Resuming | 529 with `resumption_token_check_unavailable` | Resend, same token |
| Resuming | Stream `error` event | Remove that stream's new output from the display, then resend with the same token |
| Resuming | No response arrived | Resend, same token |
| Resuming | 400 with a `resumption_` code | Apply the fix for that code |
| On a message thread | `thread_` code | Follow the thread error steps |
| First | Connection dropped | Use the error recovery steps of streaming messages |

Row two is easy to misfile. The prefix `resumption_` resembles the 400 codes, but this code comes with a 529 and is treated like any other 5xx error.

In row three the cleanup matters because each retry that the API serves generates new output. What the failed stream had just produced doesn't belong on screen.

The last row can't be resumed at all. Tokens arrive only when a response ends, and this response never ended.

All four resend rows have a cost: the API bills every retry that it serves, and a retry can run server tools again.